Six months into a company-wide push to adopt AI, a head of staff training hears steady complaints that the change is hard. He wonders whether another firm has admitted to the difficulty and still judged the effort necessary. Rakuten, a global technology company with over 70 businesses, calls its company-wide AI strategy "AI-nization." Under it, Rakuten moved from using Claude Code to accelerate software development to building AI agents that work alongside employees in every business function.

Yusuke Kaji, General Manager of AI for Business at Rakuten, told Anthropic in a Q&A about Claude Managed Agents: "AI-nization is tough, but it is a required step to fully realize the potential of agentic systems." He linked this to the lesson he called Rakuten's biggest, that a company has to completely transform how it works to maximize the "marginal returns to intelligence."